`activity_types[]` is the query parameter on `GET /v1/compliance/activities` that narrows the Compliance API Activity Feed to the listed activity types. When a request uses it and omits `org_security_control_attestation_updated`, Security posture activities do not reach the integration. This cURL request names the type, so it reads only those activities. It needs a Compliance Access Key that covers the organization and has the `read:compliance_activities` or `read:org_audit` scope.

```bash
curl --fail-with-body -sS -G \
  "https://api.anthropic.com/v1/compliance/activities" \
  -H "x-api-key: $ANTHROPIC_COMPLIANCE_ACCESS_KEY" \
  -H "anthropic-version: 2026-10-21" \
  --data-urlencode "activity_types[]=org_security_control_attestation_updated"
```